**Q: Everything we run on Claude Platform lives in the Default Workspace, including Managed Agents. I assumed the workspace spend limit catches all of it. Does it?**

Not necessarily. A workspace spend limit is the final backstop on a workspace's spending, but on the Default Workspace it can miss some usage. Managed Agents sessions are one example. The organization's spend limit covers that usage, so rely on the organization-level limit for it.

For individual sessions, a Managed Agents session budget gives you a hard dollar stop. Its amount is in cents, so "500" means $5. The session budget and the workspace limit both cap damage, and neither one reduces what each task costs.